The AI Fluency Index report, which Anthropic published in February 2026, described AI fluency as a matter of degree: as with any skill, most people can develop their techniques much further. Drawing on patterns in its sample of Claude.ai conversations, the report named three areas where many users could improve. These were staying in the conversation, questioning polished outputs, and setting the terms of the collaboration.